A team that opens its Enterprise Frontier Safeguards (EFS) bucket expecting readable conversation logs won't find them. EFS, the beta Zero Data Retention offering for Claude's most capable models, delivers prompts, responses, and model reasoning to that bucket already encrypted in Anthropic's format, and the bucket's owner has no way to read them. The term for this encrypted material is Sealed Safety Data.